A collector under heavy load can fail a span delivery from the Claude API in two recognizable ways. It may answer with an error because it is overloaded, is limiting the request rate, or has hit a fault of its own. It may also fail to respond in time. Hovering over **Failing** in the Claude Console's **Delivery** column for that OpenTelemetry destination helps separate them: the former likely shows HTTP status 408, 429, or 5xx, and the latter shows "Timeout".